`ANTHROPIC_WORKSPACE_ID` (the workspace's ID), `ANTHROPIC_SERVICE_ACCOUNT_ID` (the Anthropic service account's ID), `ANTHROPIC_ORGANIZATION_ID` (the organization's ID), and `ANTHROPIC_FEDERATION_RULE_ID` (the federation rule's ID) describe an Idira Secure Workload Access (SWA) workload's Workload Identity Federation setup to the Anthropic SDK. Add `ANTHROPIC_IDENTITY_TOKEN_FILE`, the path of the identity token that spiffe-helper writes, and the Python client takes no arguments:

```python
import anthropic

client = anthropic.Anthropic()
```